`Model`, `ContentBlock`, `TextBlock`, `UserMessageParam`, `AssistantMessageParam` and `Speed` are among the non-beta request and response types in the Anthropic C# SDK for the Claude API. They are defined in `Anthropic.Models.Messages` and serve calls made through `client.Messages.*`. `Speed` deserves extra attention, because `Anthropic.Models.Beta.Messages` defines a beta-endpoint equivalent under the identical name for use with `client.Beta.Messages.*`.

```csharp
using Anthropic.Models.Messages;
// Model, Speed, ContentBlock, TextBlock,
// UserMessageParam, AssistantMessageParam
```